The MCP allowlist in self-hosted Claude Managed Agents determines which Model Context Protocol (MCP) hosts your server connects to. It starts empty, and hosts that are missing from it get no connection. To give an agent an MCP server's tools, add the host to the settings file, apply the change, and then add the MCP server's URL to the agent with the MCP connector. The host has to be allowed before the agent is saved.